**Response structure when citations are enabled**

Citations change the structure of Claude's response on Amazon Bedrock significantly. When a document is sent with `"citations": {"enabled": True}` in its document dictionary, Claude no longer returns only text. The response arrives as multiple parts of two kinds. Text parts carry the regular response content. Citations content parts are new structured data that map Claude's statements back to locations in the supplied document.